**How to frame a request for /customer-research**

The customer-research skill in Anthropic's customer-support plugin starts by parsing the request. These steps show what happens before any searching begins.

**1. Check that the occasion fits.** According to its description, the skill is for a customer question that needs looking up, a check on whether a bug was reported earlier, a review of what a particular account was told in the past, or background work ahead of drafting a response.

**2. Invoke it.** Type the command followed by the question or topic:

```
/customer-research <question or topic>
```

**3. Expect the request to be classified.** The skill has Claude identify which of four types of research is needed:

- *Customer question:* something a customer has asked that needs an answer, such as "Does our product support SSO with Okta?"
- *Issue investigation:* background on a reported problem, such as "Has this bug been reported before? What's the known workaround?"
- *Account context:* history with a specific customer, such as "What did we tell Acme Corp last time they asked about this?"
- *Topic research:* a general topic relevant to support work, such as "Best practices for webhook retry logic"

**4. Expect the goal to be clarified.** Before searching, Claude is told to settle what it is actually trying to find. A factual question has a definitive answer, a contextual question requires multiple perspectives, and an exploratory question has a scope that is still being defined. Claude also considers who the answer is for: the internal team, the customer or leadership.